**Q: We don't have a logo yet. Will customers see a blank box when they look at our Linked billing app?**

They'll see your app's initials. When the logo is ready, upload it in the Claude Console as a square PNG or JPEG, between 256 and 2,048 pixels on a side and no larger than 2 MB. A 512 × 512 PNG under the size limit would qualify.

Saving works differently for the two branding settings. The logo saves as soon as you upload it. The homepage, which you enter on the app's **Appearance** tab, needs a click on **Save changes**. Linked billing, where customers pay for Claude usage through their own organizations, is in beta on the Claude API.